**I thought MCP servers only gave Claude Code things like tools and resources. A colleague says a server can hand it skills too. True?**

Your colleague is right. The feature is called Skills over MCP, and it lets an MCP server provide skills to Claude Code alongside its tools. It works for three kinds of servers: claude.ai connectors, servers you add yourself, and servers that come from plugins.

Check your version first. MCP skills need Claude Code v2.1.331 or later, and skills from claude.ai connectors have a higher minimum of v2.1.347 or later. If you work in the Desktop app, the number to check is the Claude Code version of the Code tab.